Features such as `init`, `required` and the `[NotNullWhen]` attribute are usable in the netstandard2.0 build of the official C# SDK for the Claude API only through a shim file. Each package outside the main one gains them by compile-linking that file, so a project lacking the link goes without them. According to the contributor guide in anthropics/anthropic-sdk-csharp, the file that provides them is `Shims.cs`, found under `src/Anthropic/`.